**Lost the chart digest. What else do I need on my laptop for a tunnel CA replacement?**

*Claude Enterprise MCP tunnel, Helm. Our notes have the chart version but no digest.*

`helm upgrade` needs both the chart version and the digest, so use a recovered digest if your records lack one. You also need a terminal with OpenSSL 3 and access to each install.

The certificate authority (CA) replacement steps share some defaults unless a step says otherwise. Helm commands use `values.yaml` and the name `mcp-tunnel`; if your install has another name, substitute it in every step and command. Docker Compose commands run in the install's deployment directory. With Argo CD or `kubectl apply`, including Kustomize, follow the Helm instructions wherever your tool has none of its own.